**Q: A link to a Claude chat that my coworker shared with our whole org now says "Conversation not found." He left recently, but I thought shared chats stuck around. Is the link broken?**

The link is behaving as designed. When a user is removed from a Claude Team or Enterprise organization, remaining members lose access to that user's chats, and this includes chat snapshots shared with the organization. Opening one of his shared chat URLs shows: "Conversation not found. The requested conversation either doesn't exist or you don't have permission to access it."

His data is still included in data exports run by your organization's Primary Owner, so ask that person if you need the content. His chats are also restored if he's re-added with the same email address.